**Decision guide: should you link this cloud account in the Verification Portal now?**

Anthropic's Verification Portal links an AWS account, Google Cloud project or Azure subscription to your Anthropic organization. Some situations call for a different route or a conversation first. Two abbreviations appear below: EFS is Enterprise Frontier Safeguards, and ZDR is zero data retention.

**Take a different route when:**

- Your own customers use Claude through your product on Claude in Microsoft Foundry. Leave the Azure subscription alone, because your Anthropic account team links your Foundry organization instead.
- Your goal is EFS or ZDR on Amazon Bedrock. That link starts from AWS, and the standard portal steps don't apply. If the ZDR is for your company's own use, ask your account team how to begin.

**Talk to your account team before linking when:**

- ZDR or a data retention exemption already applies to the account.
- You offer ZDR to end customers. Plan how eligible traffic will be separated before any account is linked.
- A second Anthropic organization of yours uses the account, for example the one behind Claude Platform on AWS or Claude Models on Google Cloud (Anthropic managed).
- The account is an AWS GovCloud (US) account, or the standard account associated with one.

**Hold off on using your internal organization in the portal when:**

- You offer EFS to your customers and your internal organization isn't yet linked to the organization that serves them. Opening the portal from the internal organization can block the link, and so can switching to it inside the portal.

If none of these describes you, the standard portal steps are the route to follow.